**Q: We run Claude Managed Agents in a cloud environment, and the agent needs to hit a third-party API from its shell. I read that you have to proxy every authenticated call through your own process. Still true?**

Not for cloud environments. The first-class answer there is now a vault `environment_variable` credential. You hand the secret to a vault, and the agent's shell sees only an opaque placeholder. The real secret is substituted at egress, as the request leaves the environment.

Check this option first whenever the agent must call a third-party API or run a CLI that needs an API key, token or service-account credential. Running the call in your own process through a custom tool remains the fallback when the vault doesn't fit, for example on self-hosted sandboxes, where env-var credentials are not yet supported.